**I'm adding an alert to our dashboard for custom tools that never answer. Which session state should it match? We run Claude Managed Agents on self-hosted sandboxes.**

Match a session that sits `idle` with a stop reason of `requires_action`. In Claude Managed Agents (beta, header `managed-agents-2026-04-01`), that pair is how a custom tool call that never returns appears on a self-hosted sandbox. Behind it is either a call waiting for your tool confirmation or a tool that no worker or client serves.

The same pair has one other cause to rule out. If it appears with no error event shortly after a worker claimed the session, the worker may have failed the work item because it could not mount a memory store. The worker writes that failure to its log.